The mid-conversation system message, a `{role: "system", ...}` entry added to `messages` in a Claude API request, delivers a new instruction without any edit to the top-level `system` prompt. Prompt caching is a prefix match, meaning that a byte change anywhere in the prefix invalidates everything after it, so leaving `system` untouched preserves the cached prefix. The new instruction still carries operator authority. Support depends on the model: one that lacks it rejects the request with a 400 error reading `role 'system' is not supported on this model`.